After several productive rounds, a language-tutoring app on the Claude API has only scattered eval failures left: a tone slip here, a missed idiom there. Each costs less score than the eval's chance variation between runs. The developer is tempted to enlarge one small fix until it looks substantial.

That chance variation is the noise floor. When no single failure behavior loses enough to clear it, a hill-climbing loop (change the app, rerun the eval, repeat) should treat the situation as a stall. The next step is to categorize the remaining failures instead of inflating the change, since a fix cannot gain more than its cases lose.

The round's status message should also offer more reps (repeated runs of each case) or more cases, because those are what lower the floor. Changes to the eval set or budget go back to the app's owner first.